Suppose a Model Context Protocol (MCP) client wants a refresh token, has secure storage for it, and sees that the Authorization Server metadata lists `offline_access` under `scopes_supported`. In that case it is permitted, though not obliged, to append `offline_access` to the resource server's scopes ahead of its authorization requests to that Authorization Server. Whether a refresh token comes back is still the server's decision. SEP-2207, a proposal dated 2026-02-04, states this at MAY level and calls it scope augmentation; as a historical record it gives way to the current specification and changelog.